**Per-session `model` override and `effort`**

A per-session `model` override in Claude Managed Agents changes the model configuration for one session, supplied when that session is created. It replaces the agent's `model` object in full, so the `effort` stored on the agent is not inherited. An override with no `effort` runs at that model's default effort level. To get a specific level, include it in the override's `model` object:

```json
{"id": "claude-opus-5-6", "effort": "high"}
```